# Design note: prompt-cache controls in Message Batch requests

**Context.** A team sends grading jobs through the Message Batches API (`POST /v1/messages/batches`). The jobs share a long set of instructions, and the team wants to work with the prompt cache. Four parameters in each request's `params` object are relevant.

**Where the instructions go.** The rubric is a system prompt, meaning context and instructions that give Claude a goal or role. It belongs in the top-level `system` parameter, which accepts either a string or an array of text blocks of type `TextBlockParam`.

**How the cache marker is placed.** The design uses the optional top-level `cache_control` parameter. It automatically applies a cache_control marker to the last cacheable block in the request, so the position of the marker follows from which cacheable block comes last.

**How to populate the cache without output.** The required `max_tokens` field has a minimum of `0`. A request with `max_tokens` set to `0` populates the prompt cache and generates no response. Grading requests, which need an answer, use a positive value.

**How to investigate a miss.** The optional `diagnostics` parameter provides request-level diagnostics. When a request supplies `previous_message_id`, its response includes `diagnostics.cache_miss_reason`, which explains any divergence in the prompt cache from that earlier request.

| Goal | Parameter in `params` |
|---|---|
| Carry the shared rubric | `system` |
| Mark the last cacheable block | `cache_control` |
| Populate the cache with no response | `max_tokens` set to `0` |
| Explain a cache divergence | `diagnostics` with `previous_message_id` |